**What keeps Claude Code background sessions running without a terminal**

Background sessions in Claude Code go on working once the terminal or agent view is closed because a separate service hosts them, one Claude Code process per session. That service is called the supervisor. It comes up the first time you open agent view, a research preview feature, or send a session to the background. For authentication, it and its sessions rely on the stored credentials already used by your interactive sessions.